**`init completed successfully` in the MCP tunnel setup log**

`init completed successfully` is the last line that the setup component of a Claude Enterprise MCP tunnel logs after a successful run. The setup component is the `setup` service in the Docker Compose stack, and it prepares the proxy's server certificate. The line marks success both when you use a setup token and when you supply your own CA. If a run with a setup token fails, don't delete `data/`. Correct the setup error, and then repeat the same command.